**Which field in the Anthropic Go SDK controls whether Claude works through a problem first, and where does that reasoning show up?**

The field is `Thinking` on `anthropic.MessageNewParams`. Setting it enables Claude's internal reasoning, and the response content then holds `ThinkingBlock` entries ahead of the final `TextBlock` that carries the answer.

```go
adaptive := anthropic.ThinkingConfigAdaptiveParam{Display: anthropic.ThinkingConfigAdaptiveDisplaySummarized}
params := anthropic.MessageNewParams{
    Model:     "claude-opus-5-6",
    MaxTokens: 16000,
    Thinking:  anthropic.ThinkingConfigParamUnion{OfAdaptive: &adaptive},
    Messages: []anthropic.MessageParam{
        anthropic.NewUserMessage(anthropic.NewTextBlock("Is 1,001 a prime number?")),
    },
}
```

This example uses adaptive thinking, the recommended mode for Claude 4.6+ models. On Claude Opus 5.6 thinking is always on even with `Thinking` unset; the `Display` setting here asks for summarized thinking text, which that model otherwise returns empty.